JSON saved with Windows PowerShell 5.1 gets a byte order mark, and in Enterprise Frontier Safeguards (beta) that mark causes Anthropic to treat your answer to a Safety Case as if none had been sent. A size over 256 kB, a duplicated key, content other than plain JSON, or encryption other than the bucket's default also breaks the rules. All of these limits apply to the response file that your team writes under `review-responses/`.